**Troubleshooting: Claude Approvals waits for a reviewer who can't approve**

*Applies to Claude Approvals, in public beta on Team and Enterprise plans.*

**Symptom.** The **Claude Approvals** check is waiting for someone whom a classifier added, and that person is unable to approve.

**Cause.** A custom classifier with `reviewers` in the `tools` list of its `def.yml` can add up to 8 reviewers and remove the ones it added. When a rule that applies reads that classifier's answer, the check can wait for those people in addition to `seats`, the number of approvals in the rule's verdict.

**What doesn't work.** Editing the prompt inside the blocked pull request doesn't change its run. Approvals uses the definition and prompt on the default branch, and a pull request's own copy doesn't run. The files in the classifier's folder are also protected files.

**Fix.**

1. Change the classifier's prompt so that it stops adding that person, and merge the change to the default branch.
2. Allow five minutes.
3. Post this comment on the blocked pull request:

```text
@claude approvals rerun
```

**Why the rerun is needed.** An edit to `def.yml` or `prompt.md` counts once it reaches the default branch, but an open pull request keeps its existing check until its next evaluation, such as a push or a rerun. That evaluation discards the earlier answer, and the classifier can run again with the corrected prompt.

**Prevention.** Identify reviewers by login in the prompt, and name only people who have write access. If the policy file lives in a subdirectory, list the classifier only under `advisory`, where it runs and is billed but decides nothing.